A video production agent written in C# starts slow render jobs and keeps working while they run. To keep its history neat, it overwrites each job's old entry once the finished clip arrives. In long sessions the Claude API then answers with `The block is bound to a different conversation`.

The renders are async tool calls. One cause of this error is an async tool call that was running during compaction at a token threshold and that was later edited or removed. The agent's overwrite is exactly such an edit.

The call and its latest result must stay as they are in `Messages`, the field's name in C# and Go (`messages` elsewhere). When the finished clip arrives, the agent sends that later result in a new block and leaves the earlier entry alone. The error has other causes too, so this is one to check.